# Troubleshooting: Claude still uses memory after it was turned off (Claude Desktop on 3P)

**Symptom:** In Claude Desktop on third-party (3P), the mode that uses your organization's inference provider, Claude reads or saves memory notes after an administrator disabled memory through `disabledBuiltinTools` or a user paused it in **Settings > Your Claude**.

**Cause 1: the entry is too broad.** Look for `mcp__memory` or `mcp__memory__*` in `disabledBuiltinTools`. Nothing else turns memory off, so a pattern like `mcp__*` leaves it running. The entry also needs Claude Desktop 19.9903.0 or later. Either valid entry blocks any MCP server named `memory` as well.

**Cause 2: the session is a Code session.** The entry stops reading and saving in tasks, chats, and scheduled tasks, in projects and outside them. The memory that Claude Code keeps in Code sessions lies outside its reach.

**Cause 3: the session predates the administrator's entry.** On versions before 20.24353.0, a session that began before the entry was added follows it only the next time that session starts. In Claude Desktop 20.24353.0 or later, the entry reaches even a turn that is under way once the app applies it, apart from a command or upload that Claude had already begun.

**Cause 4: the session predates the user's pause.** A pause made with the **Use memory in sessions** toggle depends on the version:

- Before 19.9903.0, sessions started while memory was on can keep reading and saving notes.
- In 19.9903.0 and later, the pause counts from the next message in every task and Chat conversation on the device.
- In 20.24353.0 or later, it also counts mid-turn, with the same exception for a command or upload already begun.